**Q: `"project"` vs `"local"` in `setting_sources`: what's the difference? Python Claude Agent SDK.**

Each value points at a different settings file. `setting_sources` is the `ClaudeAgentOptions` option that selects which filesystem settings your agent loads.

- `"project"` loads `.claude/settings.json`, which is version-controlled and shared with the team. It also brings in CLAUDE.md and custom slash commands.
- `"local"` loads `.claude/settings.local.json`, which is gitignored and holds local settings. The Claude Cookbook's chief of staff agent configures its hooks there.

An agent that needs CLAUDE.md, slash commands and hooks configured in the local file should therefore list both:

```python
setting_sources=["project", "local"]
```

A third value, `"user"`, maps to the global `~/.claude/settings.json`. Passing `setting_sources=[]` runs the agent in isolation, and since claude-agent-sdk 0.2, leaving the option unset loads every source.